# Questions and answers: Claude Code and 401 responses from Google Cloud's Agent Platform

**Claude Code tells me `Please run /login` after a 401 from Agent Platform, and logging in doesn't help. Why?**
Versions before v2.1.273 showed the generic `Please run /login` or `Failed to authenticate` message for that 401, and following it can't refresh Google Cloud credentials. The dedicated message for this case begins `Google Cloud credentials expired or invalid`.

**My requests go through an LLM gateway and I have `CLAUDE_CODE_SKIP_VERTEX_AUTH` set. What do I refresh?**
Refresh the gateway token, which is held in `ANTHROPIC_AUTH_TOKEN` or `ANTHROPIC_CUSTOM_HEADERS`, and then retry the request.

**I set `CLAUDE_CODE_USE_ANTHROPIC_GOOGLE_CLOUD`. Do the Agent Platform credential steps apply to me?**
No. With that variable set, follow the steps for Claude Models on Google Cloud (Anthropic managed) when `Google Cloud credentials expired or invalid` appears.

**I refreshed my credentials and the error came back. What is the next check?**
Confirm that the identity works outside Claude Code. Run this command in the same shell:

```bash
gcloud auth application-default print-access-token
```

**Is there a case where I shouldn't try any of these fixes?**
Yes. When the hint in the message says credentials are managed by this environment, the credential is owned by the app that launched Claude Code. Retry, or contact your administrator.